**A conversation about a tool that ran before anyone clicked**

*Dana had built a TypeScript client for Claude Managed Agents on Anthropic's reference custom tool loop, the pattern for custom tool calls that can pause for approval. She brought a puzzle to Ravi.*

**Dana:** A call had `evaluated_permission` set to `ask`. My approval dialog was on screen, then it closed and the tool ran.

**Ravi:** Look for a `user.tool_confirmation` event with that call's ID in `tool_use_id`. The loop treats the first one processed as the decision and ignores who sent it. An allow also ends any prompt still open.

**Dana:** Why accept one from elsewhere?

**Ravi:** So that another client can approve, or so that an answer sent by an earlier run of your process still counts after a restart.

**Dana:** Then could a script approve itself?

**Ravi:** Yes, if it can use an API key, a Claude API access token or a self-hosted worker's cloud credentials. Those belong out of its reach.

**Dana:** In our setup I can't fully guarantee that.

**Ravi:** Then stop trusting the event alone. Save your user's answer before you send it, and run an `ask` call only if the saved answer allows it.

```typescript
const approved = await approvedByUser(call.name, call.input, signal);
await saveAnswer(call.id, approved); // your own store, written first
await client.beta.sessions.events.send(session.id, {
  events: [
    {
      type: "user.tool_confirmation",
      tool_use_id: call.id,
      result: approved ? "allow" : "deny",
    },
  ],
});
```

**Ravi:** Here `approvedByUser` is your prompt function, and you check the store again before executing the tool.